After a run of Anthropic's computer-use-best-practices demo, a user may want to read the exact instructions the model received and view every screenshot in turn order. Both are available once a run is selected from a sidebar: expanding System prompt reveals those instructions, and scrolling the turns displays the screenshots inline. The tool that does this is the trajectory viewer, included with the demo in the claude-quickstarts repository and started with:

```bash
python -m streamlit run dev_ui/trajectory_viewer/app.py
```